**Stopped mutating the opening user message on Claude Haiku 5.5. Same conversations break at the same turns. So that edit was harmless all along?**

No such conclusion follows. With preserved thinking on the Claude API, the count of dropped thinking blocks stays put for as long as any edit is left on the first-break pair, the two requests where a conversation first lost its reasoning. If the system prompt is also changing there, a replay probe run after one correct fix shows the same breaks as before. Hold off on reverting and run `prefix_diff.py` on that pair. If `messages[0] (user) content[0] (text) changed` has disappeared from the output, the fix worked, and the lines still printed are your remaining work.